**I run a small Shopify shop and half my messages are either "will this discount work?" or "where's my refund?" Would the Chatway plugin for Claude help with both kinds?**

Its marketplace listing says it covers both. On the sales side, Shopify Customer Support by Chatway identifies sales opportunities and picks out questions about Shop Pay, discounts and product variants. On the after-sale side, it drafts personalized replies to requests about orders, shipping, tracking and refunds. A discount question falls in the first group and a refund request in the second. One limit applies throughout: the plugin works with Chatway conversations and has no direct access to live orders.